# Comparison: the sign-out endpoint and the Members page action in Claude Enterprise

A Claude Enterprise organization has two ways to sign a member out of Claude on every browser and device. One is the beta Admin API request `POST /v1/organizations/users/{user_id}/sign_out`. The other is the **Sign out everywhere** action on the Members page of claude.ai organization settings.

| | Admin API request | **Sign out everywhere** |
| --- | --- | --- |
| What it takes | A key with the `write:members` scope | Being an owner or the primary owner |
| Targeting an owner | Allowed | Allowed, except on the owner's own account |
| Targeting a `membership_admin` | Allowed | Allowed |
| Targeting a member whose custom roles include the permission to manage owners | Allowed | Allowed |
| Targeting this organization's primary owner | Refused with 400 | Not possible |

The last row has no workaround inside the organization. Nobody there can sign out the primary owner, who ends their own sessions from their account settings in claude.ai. Through the API, the refusal appears as `cannot_sign_out_primary_owner` in `error.details.error_code`, with `error.type` set to `invalid_request_error`.

In the Python SDK, the API route is a single call:

```python
client = anthropic.Anthropic()

user = client.beta.organization.users.sign_out("user_01AbCdEfGhIjKlMnOpQrSt")

print(f"id: {user.id}")
```

The key behind that call does not depend on its creator staying in place. It still works after that person moves to another role or leaves the organization. The endpoint does depend on availability, though: a 400 with the code `organization_not_enrolled_in_beta` means it isn't available to your organization.

An owner who has no key yet can use the Members page action, which ends the same sessions, trusted devices, and OAuth tokens and removes the same push-notification registrations.